A small-business owner wanted to hand her next product launch to AI agents, but her plans existed only as half-formed thoughts and notes spread across several documents. Anthropic's September 29, 2026 article on how Asana works with agents recommends thinking the work through and structuring it before any agent acts. It gives three steps. First, bring the unstructured pieces, whether an idea, a Slack conversation, or scattered notes, to Claude. Second, debate and discuss with Claude as a thinking partner until the next steps are clear. Third, log the actionable items into projects and tasks in the Work Graph, Asana's model of tasks, projects, goals, and conversations with defined owners and dependencies. Once the items are there, both agents and colleagues can pick them up.